**`Connection closed by UNKNOWN port 65535` when testing a container entry**

Fatima, a machine learning engineer, wants Claude Desktop SSH sessions inside her Docker container and wrote this `~/.ssh/config` entry:

```text
Host devbox-container
  User dev
  ProxyCommand ssh build.example.com docker exec -i devbox /usr/sbin/sshd -i
```

Running `ssh devbox-container` ends with `Connection closed by UNKNOWN port 65535`. To test the container's SSH server setup, she runs this in the same terminal, with her own machine and container names:

```bash
ssh build.example.com docker exec devbox /usr/sbin/sshd -t
```

The output decides the fix:

* `Missing privilege separation directory: /run/sshd`: create that folder in the container.
* `no hostkeys available`, while the container does have host keys: add `-u root` after `exec` in both the test command and the entry.

After the second fix, the entry's last line reads:

```text
  ProxyCommand ssh build.example.com docker exec -u root -i devbox /usr/sbin/sshd -i
```

Fatima retests until a container shell opens without a prompt.